**Q: Is there a proper way to look at and change my `ant` profiles, or am I supposed to hand-edit the JSON files?**

The `ant` CLI, the command-line tool for the Claude API, has a group of `ant profile` subcommands that inspect and edit profile state directly. A profile is the named record under which the CLI keeps a sign-in, along with settings such as its organization and workspace. Three of the subcommands cover listing, reading and writing:

```bash
ant profile list
ant profile get --profile other-ws
ant profile set workspace_id wrkspc_01... --profile other-ws
```

Use `list` to see your profiles, `get` to inspect one, and `set` to write a setting on one. The `--profile` flag names the profile that the command works on.